The owner of a small kitchenware shop is wary of an assistant that might hand her a long report or quietly change her prices. She wants to know what she will actually receive when she asks for a new price on a pan.

The merchant agent in Anthropic's anthropics/commerce-agents repository answers this in its pricing-promotions skill, which defines the deliverable in one line: "A price proposal is a few figures the tools returned, one staged change, and its preview." The figures come from tool results, and there is a single change. Staged means the change is held, since every merchant write in the repository waits until a person approves it. The skill adds that the operator, the staff member working with the agent, decides from the preview. The shop owner would look at that preview and make the call herself.